Outcome-based assignments are one type of AI Fluency assignment described in Claude Academy's Teaching AI Fluency course. They focus on products, yet the products reveal a student's skills in collaborating with AI. Two examples from the lesson "Designing assignments for AI Fluency" are having students improve AI outputs and having them compare different AI systems.